A travel-planning agent on Claude makes many tool calls per trip. Its developer pasted every conversation and search result into one HTML page to keep evidence handy, and after several tuning rounds the file became enormous.

The growth is multiplicative. In a hillclimb, Claude Platform's round-by-round eval loop, inlined content multiplies by cases x reps x rounds, where reps are repeated attempts at the same case. With 50 cases, 3 reps and 6 rounds, that is 900 transcripts. A custom results page (one beyond `report.html`) therefore keeps transcripts, tool results and large artifacts as links. Only the artifact the grade depends on appears inline, which for this agent might be the final itinerary. A side-by-side transcript view is an extra, built when the user asks for it.